**Our Claude bill jumped and my manager wants to know who caused it. I can see the total, but can I break it down by team, key or person?**

You can with the Usage and Cost Analytics API, which is in beta behind the `analytics-usage-cost-2026-08-24` header. It lets you filter and group results by dimensions such as model, workspace, API key, and the user or service account behind each request.

For your question, group the `/v1/organizations/analytics/cost` results by workspace or API key to see where the spend landed, then filter to the expensive one and group by user or service account. The `/v1/organizations/analytics/usage` endpoint gives the token side of the same picture. Both Claude Console and Claude Enterprise organizations can use it.